Leah runs a neighborhood book club. She asked Claude for iOS to make a widget that tracks chapters read, and it now sits on her iPhone Home Screen. A friend admires it, so Leah copies the widget's link and texts it over. The friend writes back that the link won't open.

Nothing is broken. A custom widget made with Claude can't be shared, either in the app or on the web, and a copied link opens only for the person who made the widget.

The friend can get a similar tracker by asking Claude for her own widget in a chat, describing the chapter count she wants. Custom widgets are in beta on the Pro, Max, and Ultra plans, and they need the latest Claude app on iOS 26.4 or iPadOS 26.4 or later.